**The deleted chat that left a trace**

Owen, an event planner, deleted a long conversation about a cancelled conference. A week later Claude still mentions the conference as if it were on his calendar.

Deleting a Claude conversation doesn't remove the memory entries generated from it. The same holds when a conversation is deleted under a retention period. Memory entries are removed separately: Owen can delete individual memories while memory is on. He opens Settings > Your Claude, selects "Manage" next to Your memory (or goes to Settings > Memory in the older Settings layout), picks the conference topic and selects "Delete."

Two related rules describe where this data goes. Saved memory is included in data exports, so an entry Owen leaves in place will show up there. Enterprise data retention policies apply to chat search and to incognito chats.